**The `claude-for-msft-365-install` plugin**

`claude-for-msft-365-install` is the plugin that configures and deploys Claude for M365, the Claude add-ins for Excel, PowerPoint, Word and Outlook, across an organization that reaches Claude through a third-party platform. That platform can be an LLM gateway, Amazon Bedrock, Google Cloud Vertex AI or Microsoft Foundry. In a single guided flow, the plugin provisions cloud resources, generates the add-in manifest and obtains admin consent. The provisioning step applies to the Bedrock direct and Vertex AI direct connection paths, where the add-in calls the provider directly.